The owner of a small construction firm figures the safest answer to a subpoena is to send everything he has, or else to send very little and see whether anyone complains.

Both ideas carry risk, according to the warning that the subpoena-triage skill in Anthropic's claude-for-legal litigation-legal plugin has Claude show to non-lawyer users before a substantive response. It reads: "Responding to a subpoena has legal consequences — missing a deadline risks contempt, over-producing waives privilege, under-producing risks sanctions." That makes three risks. Being late can lead to contempt, handing over too much gives up privilege, and handing over too little can draw sanctions. The warning continues by asking, "Have you reviewed this with an attorney?" If the owner's role is set to Non-lawyer in the plugin's CLAUDE.md, the skill tells Claude to hold off on the response until he gives an explicit yes.